**Design note: one middleware contract for services in several languages**

*Context.* A team runs services in several languages, each calling Claude through the Anthropic SDK, and wants consistent request timing. SDK middleware, a hook that wraps the sending of each request, provides the place for it.

*Platform coverage.* Middleware has stable status on the Claude API, on Amazon Bedrock and its bedrock-runtime variant, on Claude Platform on AWS, on Microsoft Foundry, and on Claude Models on Google Cloud in both Anthropic managed and Google managed forms.

*Contract.* Each timing middleware records a start time, forwards the request to the next handler in the chain, records the elapsed time, and returns the response. A middleware is allowed to examine or swap the outgoing request and the returning response. The timing middleware deliberately passes both through unchanged.

*Forwarding call.* The line between the two clock readings depends on the language. Python writes `call_next(request)` and Ruby writes `call_next.call(request)`. TypeScript uses `next(request)`, Go uses `next(req)`, and PHP uses `$next($request)`. Rust calls `next.run(request)`. C# passes an extra value in `next(request, cancellationToken)`, as does Java in `nextClient.execute(request, requestOptions)`.

*Meaning of the metric.* The SDK sends each automatic retry through the full middleware chain again, so a timing middleware produces one sample per attempt. An API call that is retried yields several samples. Dashboards should label this metric as attempt duration, and the number of samples should not be read as the number of API calls.